Suppose a program in a Claude Enterprise organization needs an Enterprise Admin API key with a scope outside the Compliance API, such as `read:analytics`. Creating it in claude.ai falls to the primary owner, who can pick from all scopes. If the program needs only Compliance API scopes on a key for one organization, an organization owner of that organization can create it as well. One of those two roles is always required there.